Autonomous Service Workforce is Zendesk's name for its long-term goal. In it, AI handles 80% or more of customer and employee requests, and people handle the rest with help from AI. Anthropic's Zendesk case study, which covers the company's Claude-powered custom agents, says that Zendesk planned next to offer more specialized agents built for specific industries and types of work.